A board-game publisher's engineer wants the pods that connect Claude to the playtest-feedback server to stop making arbitrary outbound connections. She changes one chart value, applies it, and finds that outbound traffic from the pods is as open as before.

The value is right. The Helm chart for the Claude Enterprise MCP tunnel stack limits the tunnel pods' egress (outbound traffic) with this entry in `values.yaml`:

```yaml
networkPolicy:
  egress:
    enabled: true
```

The policy takes effect only when the cluster's network plugin enforces NetworkPolicy, so she checks the plugin next. Without that enforcement, the setting restricts nothing.

Once it is enforced, `networkPolicy.egress.mcpServers` decides which servers are reachable. Left empty, the list allows all pods in the release's namespace. The first entry ends that default, and every routed server must then be listed, including those in the same namespace.